Having Anthropic host the agent loop, the execution of tools, and the runtime hands off more of the implementation than any other way of building with Claude. The Messages API has the developer run the infrastructure, and the Claude Agent SDK uses a process the developer operates. The path where Anthropic does the hosting is Claude Managed Agents.